Fetching one Plugin version from a shell takes a URL and two headers, one for the API version and one for the key as a bearer token. The variables below hold the Plugin ID, the version (an ID or `latest`) and an accepted key, such as an Admin API key with the `read:plugins` scope.

```bash
curl https://api.anthropic.com/v1/organizations/plugins/$PLUGIN_ID/versions/$VERSION \
    -H 'anthropic-version: 2026-10-21' \
    -H "Authorization: Bearer $ANTHROPIC_API_KEY"
```

This curl command calls the Claude API's Get Plugin Version endpoint, which only Claude Enterprise organizations can use.